**Getting JSON or a specific tool call without forcing one**

Suppose an app forced a tool call only to receive JSON in a set shape, and its Claude model doesn't support forced tool use. Structured outputs meet that need. Had the aim been tool inputs that match the schema, strict tool use would be the fit. Had it been getting a particular tool invoked, the request should name that tool in a `user` message, and the app should verify the call happened. In each case, the Claude API's `tool_choice` type is `auto`.